**HTTP 200 means success, so why does Claude Code report `API returned an empty or malformed response (HTTP 200)` when I use our gateway?**

A 200 status doesn't guarantee that the body came from the Claude API. This error means that your LLM gateway (the proxy your organization runs between Claude Code and the model provider), or another proxy along the way, answered with a non-API response. Often that is an HTML error page or a login page.

Send a curl request to the gateway and look at what comes back. The repair belongs on the gateway route that is returning something other than a Claude API response, so take the curl output to whoever operates the gateway.